**Is Claude Whiteboards still a beta thing?**

No. Anthropic's Claude changelog announced that Claude Whiteboards is generally available, which ended the beta period the feature had entered in November. Claude Whiteboards is the shared board where a team brainstorms together with Claude. The changelog entry, titled "Claude Whiteboards is now generally available", described the move out of beta and said at the same time that the feature was rolling out across the Free, Pro, Max, Ultra, Team, and Enterprise plans.